A batch job that keeps submitting without a Python error after an upgrade to the `anthropic` SDK 1.x may still contain sampling keys. Running the code will not expose them at the SDK level, because the library forwards such a key with the request. Static checking does expose them: `pyright` or `mypy` reports the key, since `temperature`, `top_p` and `top_k` are no longer listed in the `params` TypedDict for each request of `messages.batches.create()`. Forwarding does not guarantee acceptance, as Claude Opus 4.7 and later, for example, refuse any request carrying one.